Maintenance reports reach a property management backend as tenant text messages. The backend is Rust, and its author wants each message as a struct without writing a schema file that duplicates the struct's fields.

The Claude Rust SDK supports structured outputs, which make Claude's answer follow a JSON schema, directly from a type. Derive `Deserialize` from `serde` and `JsonSchema` from the `schemars` crate, then name the type in `parse()`:

```rust
use anthropic::{
    Client,
    types::messages::{MessageCreateParams, MessageParam, Model},
};
use schemars::JsonSchema;
use serde::Deserialize;

#[derive(Debug, Deserialize, JsonSchema)]
struct RepairTicket {
    unit: String,
    problem: String,
    water_leak: bool,
}

#[tokio::main]
async fn main() -> anthropic::Result<()> {
    let client = Client::from_env()?;
    let question = MessageParam::user(
        "Extract the repair details: Unit 4B, the kitchen sink is dripping onto the floor.",
    );
    let params = MessageCreateParams::builder()
        .model(Model::ClaudeOpus5_6)
        .max_tokens(1024)
        .messages([question])
        .build();
    let response = client.messages().parse::<RepairTicket>(params).await?;
    println!("{:?}", response.parsed_output?);
    Ok(())
}
```

The SDK transforms the schema of `RepairTicket` and sends it as `output_config.format`. The deserialized value comes back in `response.parsed_output`, which needs its own `?` to unwrap.